# Decision guide: which key opens the right menu in Claude Docs?

Claude Docs has separate action menus for doc tabs (a doc's tabs), table cells, links, and images. Pick the key by what you want to change. Return is the Enter key on Windows.

**To rename or manage a doc tab,** work from the list of doc tabs shown beside the text. F2 renames the doc tab, provided the doc is one you can edit. Shift+F10 opens the doc tab's menu.

**To add or delete a row or column,** press Shift+F10 inside a table cell, or the Menu key on a Windows keyboard that has one. Screen readers announce "Cell actions." Move with the Down arrow and Up arrow, choose with Return or Space, and go back to the cell with Escape or Tab. Once you've inserted a row or column this way, Cmd+Y (Ctrl+Y on Windows) inserts another.

On a Mac laptop, both of those menus open with Fn+Shift+F10.

**To change a link,** place the cursor inside it and press Cmd+K (Ctrl+K on Windows). Four actions are offered: open, copy, edit, and remove.

**To describe an image for people who can't see it,** select it by moving the cursor onto it with the arrow keys, without typing, since typing replaces a selected image. Press Cmd+F6 (Ctrl+F6 on Windows), use the Left arrow or Right arrow to find "More actions," and press Return. Choose "Edit alt text" from the menu and type the description. Return saves it, and Escape cancels.